**`effective_external_key_id`**

`effective_external_key_id` is a field in every region's CMEK (customer-managed encryption key) status within Google-managed project data controls, a Claude API beta for Claude on Google Cloud's Agent Platform. It holds the ID of the External Key (`ekey_...`) that the region applies now. While a replacement key is `pending` or `failed`, the field shows the previous key. Its value is `null` when the region applies no key.